**Is it fair to say Apollo wants AI to work alongside salespeople instead of taking their jobs? And what did it plan to build next?**

That matches the position of Tyler Phillips, AI Product Lead at Apollo. In Anthropic's customer story about the sales engagement platform, he said, "I believe in human plus AI versus replacing humans," and added, "We're creating a cohesive end-to-end experience where Claude acts as your teammate." Apollo described its next step as building an agentic system that can do three things: execute actions through Apollo's APIs, answer product questions, and guide users through complex workflows. The story presented this system as Apollo's next frontier, not as a finished product.